**Q: In our Claude Code OpenTelemetry data, `tool_input` for SendUserMessage shows a length but no text. How do I get the message itself?**

Turn on response logging. Claude Code 2.1.332 (November 25, 2026) changed `tool_input` to show only the length of text that Claude sends through SendUserMessage or Cowork's message tool, unless response logging is on. This environment variable enables it:

```
OTEL_LOG_ASSISTANT_RESPONSES=1
```

The same release added an OpenTelemetry `assistant_response` event for text sent through those two tools. That event also depends on response logging being on.